**Is there anything on Claude Academy for teachers who want students to get better at the actual back-and-forth of working with AI?**

Yes. Claude Academy's course "Teaching AI Fluency" has a lesson on exactly this. It is the third lesson, titled "The Description-Discernment loop", and it runs 30 minutes. The lesson shows instructors how to teach the moment-to-moment craft of building cognitive environments, meaning working setups of shared context and understanding in which humans and AI collaborate effectively. It includes a video, key takeaways, an exercise for drafting a concrete lesson plan, and reflection questions about your learning objectives and your teaching style.